**Is the proxy setup broken, or is only the artifact host refused?**

When Claude Code says the proxy refused the connection for an artifact, sending a request to a different host through the same proxy separates the two possibilities. Success narrows the problem to the artifact host, while a matching failure tells you to repair the proxy setup before anything else. Confirm the proxy variable's address and credentials, open the shell you launch Claude Code from, and use `curl` (`curl.exe` on Windows PowerShell) with your proxy URL in place of the example:

```bash
curl -x http://proxy.example.com:8080 -I https://api.anthropic.com
```